**Q: Our clinic's students change every semester and clients get tired of repeating themselves. Does the communications log in Anthropic's legal-clinic plugin address that, and does it matter for the client file too?**

The plugin's /client-comms-log skill lists both among its reasons for keeping the log. On turnover, it calls the benefit continuity at handoff: the next semester's student takes over the case and reads the log instead of re-asking the client questions that were already answered. On the file, the skill points to file retention. It says law school clinics have obligations to maintain complete client files, and that communication history is part of such a file. The plugin is published in the anthropics/claude-for-legal repository.